`bundle_id` is the path parameter of List Bundle Domains, the beta Claude API endpoint that lists the hosts a Claude Tag Bundle allows or blocks. It is a string holding the Bundle's identifier, which starts with `capp_`. With the example identifier `capp_011CZkZjLP1cWxj5EtMmdgbq` filled in, the request line reads:

```
GET /v1/organizations/claude_tag/bundles/capp_011CZkZjLP1cWxj5EtMmdgbq/domains
```